Extra reasoning after user turns brings better coherence, instruction following and coding quality across a long session, at the price of a tendency toward higher token use. Anthropic reported this tradeoff on April 16, 2026 for interactive, synchronous coding agents, meaning those in which a person sends multiple turns. Autonomous, asynchronous agents that receive only one user turn can show different token usage and behavior. The model that Anthropic was describing is Claude Opus 4.7, in an article on using it with Claude Code.